**All our Claude Code traffic goes to an LLM gateway via `ANTHROPIC_BASE_URL`. OK to block `api.anthropic.com` if people use fast mode?**

Keep it open. If developers use Claude Code's fast mode behind an LLM gateway set with `ANTHROPIC_BASE_URL`, `api.anthropic.com` has to stay reachable through your proxy.

The reason is the fast mode availability check. When Claude Code sends that check, it addresses `api.anthropic.com` and never the gateway, so `ANTHROPIC_BASE_URL` doesn't redirect it. The request does travel through any HTTP proxy you have configured, which makes the proxy the place to allow the host. The check isn't sent in every situation, but whenever it is sent, it takes that route.